Before an agency's purchased balance of Claude usage runs low, its administrators receive a warning, which Anthropic calls a burndown alert and which is sent automatically. To see where the usage has gone, they can break it down by individual user or by model in the admin console. Both features belong to Claude for Government, as Anthropic announced it on July 7, 2026.